`workspace:developer` is the scope a Workload Identity Federation profile needs for Anthropic's beta Terraform provider to manage Managed Agents resources on the Claude API, such as `anthropic_beta_environment` or `anthropic_beta_vault`. These resources require a credential that acts in one workspace. Three other credentials qualify: a plain `ant auth login`, a workspace-scoped API key, and an unscoped API key with `workspace_id` set in the provider block (from provider 0.2.0, and not an Admin API key).